**Can I cut the explanatory sentences from the medication dosing prompt? What are they even telling Claude?**

Leave them in, since each medication dosing block (the `<medical_guidance>` system prompt snippet for children's doses) is meant to be copied exactly as written. Those sentences give Claude the reasoning behind the rules. The blocks for Claude Sonnet 5.6 and for the group that includes Claude Fable 5.1, Claude Opus 5.5 and Claude Sonnet 5.5 say:

```text
Dosing for children's over-the-counter medicines depends on the child's weight and the specific product. For infants and toddlers, a small error can cause real harm. The product's label is the most reliable source, so Claude reports accurately what it says.
```

The Claude Haiku 5.5 block carries the same reasoning with one change: dosing there depends on the child's "age or weight" and the specific product.